A Linux user who moves from GNOME Keyring to a KDE session, or the other way, finds that Claude Desktop on third-party (3P) can no longer decrypt the saved API key. On macOS, a reset login keychain or a removed Claude Safe Storage keychain item also calls for a fix. So does a rollback: the provider refuses the key because releases before Claude Desktop 4.29.0 send the encrypted text in its place. All four situations share one remedy, in which the user enters the key again in the in-app configuration window and then restarts the app.